`defaultMode` and `disableAutoMode` are two controls that Claude Code admins have over permission modes, as Anthropic described them on August 7, 2026. With `defaultMode` in managed settings, an admin can pin an organization-wide default permission mode. With `disableAutoMode`, an admin can turn auto mode off entirely. Auto mode is the permission mode that routes each tool call through a classifier instead of prompting the user for approval.